**Q: Wire format and size limits for srt-proxy decider messages?**

In version 1 of the protocol between `srt-proxy` (the standalone HTTP proxy of Anthropic Sandbox Runtime) and its decider, the separate process that rules on each request, every message is a frame. A frame is a 4-byte big-endian length followed by exactly that many bytes of one UTF-8 JSON object. The object's `t` field names the message, as in this one:

```json
{ "t": "hello", "proto": 1 }
```

Frames are at most 1 MiB, with one exception. A `body` frame carries up to 32 MiB of request body as base64 in a single frame, so it can reach 44,739,302 bytes, about 42.7 MiB.